# Worked Example: How One Lawyer's Workflow Becomes a Shared Claude Skill

The adoption roadmap in Anthropic's guide "Claude for the legal industry" uses an illustrative privacy counsel to show how a skill, a workflow encoded for Claude to reuse, comes into being.

**Starting point.** The counsel has been running a DPIA (data protection impact assessment) workflow by hand.

**During the pilot.** She turns that workflow into a skill and embeds the firm's template and approval flow in it. The rest of the legal team can begin using it immediately. The roadmap treats this behavior, champions building their own skills, as a strong signal that a pilot is working.

**Why a skill appears early.** In most pilots, the roadmap says, skills and plugins come online first because they are low-risk and high-reuse. The Microsoft 365 add-ins follow and carry the team's work into Word, Excel, PowerPoint and Outlook. Claude Cowork tends to arrive near the end of the pilot, once the team is ready for matter-level work across files and apps rather than single documents.

**At scale.** In Phase 3, skills and plugins that proved useful in the pilot are distributed to more teams through admin-managed plugin marketplaces. New hires find such workflows already encoded on their first day. The roadmap recommends agreeing on an intentional governance framework that settles how skills are quality-controlled, tested before rollout and kept up to date and functional after deployment.

**Over time.** Skills compound across teams, because one built for a practice area can be adapted for another whose work shares its structure. The roadmap's illustration is that commercial and employment contract review share most of their structure. Adding a second practice group usually goes faster than the first.